The policy-redraft skill in the regulatory-legal plugin (anthropics/claude-for-legal) lists six hard guardrails and calls them "the load-bearing rules." In order, they are: the output is a proposal, not an edit; never close the gap in the tracker; applying changes to the source policy is out of scope; confirm the policy version before redrafting; make the smallest-possible edit; and carry `[verify]` tags through. If any of them would be violated, Claude is told to stop and ask.